# Questions and answers: EFS eligibility for end customers on Amazon Bedrock

These answers are for platforms, meaning companies that serve Claude to their own end customers through Amazon Bedrock and offer Enterprise Frontier Safeguards (EFS), which keeps retained prompts and responses in storage the customer controls.

**Is onboarding done once for the platform's account?**
No. It is repeated for each end customer who uses EFS, after their S3 bucket and KMS key have been chosen or set up. The eligibility check comes first. Creating a user profile, waiting for Anthropic's approval, creating a Bedrock project and linking it to the profile follow in that order.

**Does Bedrock have its own eligibility check?**
The check is the same one used on Claude Platform. It starts from the ID of Anthropic's newest eligibility list. In the Anthropic Python SDK, the call is in the beta namespace:

```python
client = anthropic.Anthropic()

page = client.beta.user_profiles.eligibility_lists.list(
    policy="efs_edc_20261119",
    limit=1,
)
```

Each entry in `page.data` has `id`, `file.size_bytes` and `file.sha256`. List IDs carry the prefix `elst_`.

**Where does the lookup happen?**
On the platform's own systems. The platform downloads the list and looks for the end customer in it, and the Anthropic account team can provide a script for the job.

**What if the customer is missing from the list?**
Contact the Anthropic account team.

**What is the list ID used for afterward?**
It becomes `eligibility_list_id` in the attestation. `client.beta.user_profiles.create` takes a `name`, `betas=["platform-efs-attestation-2026-11-05"]`, and `policy_attestations` keyed by `"efs_edc_20261119"` with `"type": "list"`. The resulting user profile, which identifies the customer to Anthropic, has an ID starting with `uprof_`.